# Reading Plugins with a Compliance Access Key

A Claude Enterprise organization's plugins and plugin marketplaces are served by the Plugins API, which is part of the Admin API. They are not Compliance API resources. A Compliance Access Key (a key of the form `sk-ant-api01-...` used for the Compliance API) can nevertheless call the Plugins API's read endpoints directly, under two conditions: the Compliance API is on, and the key carries the `read:compliance_org_data` scope.

## What the key can read

The read access covers four groups of operations:

1. **Plugins.** List them, or retrieve one.
2. **Versions.** List the versions of a plugin, retrieve a version, and download that version's files.
3. **Installation settings and shares.** List a plugin's installation settings, and list its shares.
4. **Marketplaces.** List plugin marketplaces, or retrieve one.

## Which rate limits apply

The type of key does not decide where these calls are counted. Plugin reads made with a Compliance Access Key count against the Admin API's rate limits, and the Compliance API's rate limits are not the ones consumed. A job that lists organizations through `/v1/compliance/organizations` and then lists plugins therefore has to plan its plugin calls around the Admin API's limits, even though one key authenticates both steps.

## Where read access ends

`read:compliance_org_data` reaches the read endpoints of the Plugins API. Modifications use a different credential: an Enterprise Admin API key with the `write:plugins` scope. That key and scope are needed to create, change or delete a plugin, to change a plugin's installation settings, and to change a marketplace's settings. A tool that only inventories plugins can run on the Compliance Access Key alone, while a tool that also removes a plugin needs the Enterprise Admin API key for that step.